**Q: I set `disableFeatureDiscovery` in Claude Desktop on 3P just to silence update notices. Now new hires aren't asked about their role, and they never see the plugin walkthrough. Is that a bug?**

That is intended behavior. The managed-configuration key `disableFeatureDiscovery` (boolean, default `false`, available since version 1.21459.0) does more than hide the "What's new" nudge and new-feature tips. In Claude Desktop, it also skips the question about a new user's role on first start, along with the guided setup of plugins and connectors that comes after that question.

The guided setup itself remains available. A user can launch it by running:

```
/setup-claude
```

If you want to keep announcements hidden, tell new hires to run that command when they want the walkthrough of plugins and connectors.